**Q: Our Enable Claude Tag in Slack switch is locked by organization policy. We'd still like Claude in Slack. What options are left?**

When a compliance configuration locks that switch, start by checking which Claude organization the Slack workspace is paired to. A company with more than one organization, such as a trial organization alongside the main one, may have paired the wrong one. If the workspace is already paired to the organization you intended, ask your account team about creating a separate Claude organization without that configuration, and connect the Slack workspace to the new organization instead. Keep in mind that revoking an existing pairing deletes the workspace's Claude data, and that deletion can't be undone.